**Four assumptions that break a first advisor integration**

Claude Managed Agents (beta, header `managed-agents-2026-04-01`) can give a session's primary thread an advisor, a second model that it consults mid-turn. Advisor models and the `multiagent_20261001` type are not available on Amazon Bedrock. Newcomers tend to bring these four assumptions, and each is wrong.

*"Choosing `multiagent_20261001` gives me an advisor."* The `advisor` setting starts disabled. It is turned on inside the agent's `multiagent` block with `{"type": "enabled", "model": "..."}`, and those two fields are all it has. The `max_uses`, `max_tokens` and `caching` fields of the Messages API advisor server tool don't exist here.

*"If I set only `advisor`, the agent works alone."* The neighboring settings `subagents` and `workflows` default to enabled. Left out, they allow delegation to inline agents (agents defined on the fly rather than listed by you) and workflow runs (background programs that run many agents). Both need `{"type": "disabled"}` for a solo agent.

*"The advisor thread terminated, so the advice is in."* Advice comes to the primary thread as an `agent.thread_message_received` event, not as an `advisor_tool_result` block as on the Messages API. That event may show up later than the advisor thread's `session.thread_status_idle` and `session.thread_status_terminated`, so wait for the delivery itself.

*"I see `[{"type": "redacted"}]`, so the agent got nothing."* The placeholder replaces the advice on every client surface, but the agent reads the complete advice server-side. Redaction is the advisor model's policy, and it can change while the API stays the same, so accept `text` blocks as well as `redacted` ones. Never send a `redacted` block yourself: the event is refused with a 400 validation error.